Five minutes before the meeting, a production clerk needs to know whether to open the usual link or look somewhere else for today's numbers.

The last line of the run tells her. In Anthropic's Claude for Manufacturing plugin, a morning-plant-pulse run that published ends with the dashboard line and its URL, such as "Updated **Fairview: Operations Command Center**, `<url>`. Private to you until you share it." When the publish fails or the publishing tools are absent, the run ends with the fallback instead: the page in the conversation, a placement line ("save it over yesterday's"), and "The dashboard was not updated: [reason]." The skill says the run never stalls on a failed publish, so she gets either a URL or a page with a stated reason.